**Our US copyright isn't registered. I assume that makes no difference to what the ip-legal cease-desist skill lets the letter threaten?**

It does make a difference. The cease-desist skill in Anthropic's claude-for-legal ip-legal plugin notes that US suits require registration for filed claims, and that statutory damages and fees require registration before the infringement. An unregistered copyright therefore gets this flag: "We may not be able to file suit on an unregistered US copyright without registering first — `[SME VERIFY]` before the letter threatens litigation." The `[SME VERIFY]` tag marks the point as one to verify, and the skill wants that check done before the letter threatens suit.